Suppose a teammate can't open Safety Case files after your Cloud Storage bucket is set up for Enterprise Frontier Safeguards (EFS, beta). Applying the setup file doesn't give your team that access. Inside the folder named for your organization, a reviewer must be able to list and read `review-cases/`, `review-summaries/`, `review-notices/`, `review-responses/`, and `transcripts/`. Someone who answers a case must also be able to create files in `review-responses/`. Limit reads to these folders and creates to that one folder, and make both grants yourself in Google Cloud IAM.